**Why company fit can score flat in the Small Business plugin**

Scoring a lead on company fit requires knowing its company, and CRMs store that differently. HubSpot makes a skill take a second hop to the contact's associated company record; with no association, the fit dimension scores flat and gives no warning. Salesforce follows `AccountId` → `Account.Name` for a contact but has the name directly on a lead in `Company`. According to `crm-of-record.md` in Anthropic's Small Business plugin, fit is more reliable, not less, when the skills read Zoho CRM, since it can be read straight off the lead's flat `Company` field.